Say your application's own lookup tool returns records that contain links, and you do not want Claude following a link just because it showed up in that output. The Claude Messages API can stop client-side tool results from counting as a place where fetchable URLs come from. In the web fetch tool definition, the optional parameter for this is `url_sources`:

```json
{
  "type": "web_fetch_20250910",
  "name": "web_fetch",
  "url_sources": { "client_tool_results": { "type": "none" } }
}
```